The open web is one of the leak routes for ground truth (the expected answers) in a Claude Platform eval, and it applies when the model under test has web search. If the answers are published online, such a model can look them up. The other routes to close are a file in the sandbox, a checked-out repo, leftover commit history, and a grader prompt that the model can see.